**`CLAUDE_CODE_DISABLE_MODEL_ACCESS_FALLBACK`**

`CLAUDE_CODE_DISABLE_MODEL_ACCESS_FALLBACK=1` is the Claude Code setting for making rejected requests fail. Normally, when Amazon Bedrock rejects the session's model as unavailable to your account, Claude Code switches the session to another model. Turning that off takes two steps: set this variable, and remove any fallback model chain you configured, since a chain names fallback models for Claude Code to switch to.

```bash
export CLAUDE_CODE_DISABLE_MODEL_ACCESS_FALLBACK=1
```